For an important grant application, a developer at a charity wanted one particular run of their writing agent to work harder than usual. He put an effort level into the model settings that he overrode for that single session, and the level did not take effect.

This is expected in Claude Managed Agents (beta header `managed-agents-2026-04-01`). Effort, the setting for how hard Claude works on each inference call, has to be set on the agent. A level placed inside a per-session model override is not applied. The fix is to put it in the agent's own `model` object, here in Python with `anthropic>=0.118.0`:

```python
grant_writer = client.beta.agents.create(
    name="grant_writer",
    description="Drafts grant applications.",
    model={"id": "claude-sonnet-5-5", "effort": "high"},
    system="You draft grant applications.",
    betas=["managed-agents-2026-04-01"],
)
```

The create response echoes the resolved model configuration, so he can confirm the level there.